How does a PHP script show Claude's words as soon as they arrive? It loops over the stream from `createStream` (named parameters, Anthropic PHP SDK v0.5.0+) and echoes `$event->delta->text`, but only for the events that carry text. Those are recognized by two conditions: the event is a `RawContentBlockDeltaEvent`, and its `delta` is a `TextDelta`.

```php
use Anthropic\Messages\RawContentBlockDeltaEvent;
use Anthropic\Messages\TextDelta;

$stream = $client->messages->createStream(
    model: 'claude-opus-5-6',
    maxTokens: 64000,
    messages: [['role' => 'user', 'content' => 'Write a haiku']],
);

foreach ($stream as $event) {
    if ($event instanceof RawContentBlockDeltaEvent && $event->delta instanceof TextDelta) {
        echo $event->delta->text;
    }
}
```